**Q: Odd result: an identical system prompt, tools and message report different token usage on Claude Haiku 5.5 and Claude Sonnet 5.6. New tokenizer?**

The tokenizer isn't the cause. Claude Sonnet 5.6 uses the same one as Claude Haiku 5.5, Claude Sonnet 5.5 and Claude Sonnet 5. What can vary is the number of tokens that the API adds for your system prompt and tools, so totals can differ between these models even for matching input.

To size the gap for your application, take a few whole requests, with the system prompt and tools included, and compare their token usage on both models. Counting only the message text would miss the part that changes.